Ben staffs the help desk at a museum. When a curator says Claude can't open a meeting transcript, he usually asks for screenshots and guesses which permission is missing.

The Microsoft 365 connector for Claude offers a direct check for work or school accounts. Its `get_granted_scopes` tool lists the Microsoft Graph permissions the connector has for the signed-in user, and it needs no permission itself. The curator can ask Claude for that list and pass it to Ben.

He compares it with what each read-only tool requires. `search_people` finds people by name or email address with `People.Read`. `get_me` reads the user's own profile with `User.Read`. `read_resource` reads files, SharePoint pages, emails, calendar events, Teams messages, or meeting transcripts by URI, and its permission depends on what it reads. Meeting transcripts need both `OnlineMeetings.Read` and `OnlineMeetingTranscript.Read.All`.